**Q: Several Claude model/effort/thinking combos survived my quick screen. Do I now pick one winner and move on?**

Not a single one. First give every surviving configuration the full eval, since the quick first pass of a latency search covered only a subset of tasks. Then carry forward:

- the best configuration within your cost limit per task;
- the best at no more than today's cost, if that is a different one;
- every configuration tied with either of those.

Two configurations are tied when the test you chose for a difference in seconds can't separate them. The ones carried forward are those on which you later try combinations, meaning sets of other latency changes switched on together.